**I administer Claude Code for about forty developers, and we're on Claude Models on Google Cloud (Anthropic managed). I assumed I could enforce our configuration with server-managed settings. Is that right?**

No. Server-managed settings are one of the Claude Code features that don't work with Claude Models on Google Cloud (Anthropic managed), the Claude API that Anthropic runs and that you reach through your Google Cloud project. To enforce settings for the team, use managed settings on each machine instead.

In practice, a managed settings file goes on every developer's computer. That same file is where a team setup places the `env` block with the provider's three variables: `CLAUDE_CODE_USE_ANTHROPIC_GOOGLE_CLOUD`, `ANTHROPIC_GOOGLE_CLOUD_PROJECT`, and `ANTHROPIC_GOOGLE_CLOUD_WORKSPACE_ID`.